**Telling a successful web fetch from a failed one**

To learn whether a web fetch worked in the beta Claude Messages API, look at the `type` of the inner block. A value of `web_fetch_result` means retrieved content is present, and `web_fetch_tool_result_error` means there is an `error_code` to read instead. Either block sits in the `content` field of the outer block, which also has a `tool_use_id` string and may have a `caller`. That outer block, part of the `content` array of a `POST /v1/messages` response, is named `web_fetch_tool_result`.